Claude Code, used well, is an effective explainer for junior engineers. They can ask Claude to explain a file and its call sites, the places from which the code is called, before asking it to change anything. An example prompt uses an @-mention to reference the file:

```
Explain @file and where it is called from
```

The Claude Code champion kit gives this as the response to the concern "It will make junior engineers weaker."